**Tracing a Zoom Phone path back to its origin**

To check where a method or path in the Zoom plugin's Phone reference comes from, look to the official Zoom API Hub `paths` object, from which those entries are generated. Paths such as `/phone/account_settings` are listed without the base URL, which is `https://api.zoom.us/v2`. The document that the reference names as canonical for Zoom Phone endpoints is this OpenAPI JSON file:

```
https://developers.zoom.us/api-hub/phone/methods/endpoints.json
```